To read a list of webhook endpoints into a Terraform configuration, use the Anthropic Terraform provider, installed from the source address `anthropics/anthropic`. The endpoints come back as an Attributes List in a read-only attribute called `items`, with one entry for each endpoint. The data source that supplies this list is named `anthropic_beta_organization_webhooks`. Anthropic offers the provider as public beta pre-release software, and later development may bring breaking changes.